**Users reply after 20 minutes and the cached conversation is gone. Can I make it last longer?**

*We run an asynchronous coaching chat on Claude through Microsoft Foundry. Not sure whether a longer cache exists outside the main API.*

It does. The default prompt cache lifetime is 5 minutes, and a 1-hour duration is offered on every platform that supports prompt caching, Microsoft Foundry included. Add `ttl` to the `cache_control` definition:

```json
"cache_control": {
  "type": "ephemeral",
  "ttl": "1h"
}
```

The 1-hour cache comes at additional cost. It suits prompts used less often than every 5 minutes but more often than every hour, like your slow-moving chats. For a prompt sent more often than every 5 minutes, stay with the default, which keeps refreshing at no additional charge.